**The C++/CLI layer's flow in a Zoom Video SDK WinForms app**

The C++/CLI layer of a Zoom Video SDK WinForms app, the bridge between C# and the native SDK, follows four steps in the Zoom plugin's UI Integration Guide. It creates the native SDK with `CreateZoomVideoSDKObj()`. It then creates a `VideoPreviewHandler` that holds `gcroot<ZoomSDKManager^>`, a reference to the managed wrapper. Next it starts a Raw Data Pipe subscription. From then on, each `onRawDataFrameReceived` callback is converted from YUV to RGB and fires the `PreviewVideoReceived` event.